**Pre-upgrade audit questions for self-hosted Claude Managed Agents**

Answer these before upgrading. The first three apply to upgrades from any release, and a wrong answer keeps the server from starting.

**Is each database connection string complete?** It needs a host, given in the string, its PostgreSQL service file, or `PGHOST`. It needs a single port or a port per host. The username must be free of `:`, TLS must use `sslmode` and not `ssl`, and `channel_binding=require` must go unless the login is by SCRAM password.

**Where is the password?** Acceptable spots are `PGPASSWORD`, the `password` key, or the position after the username in a URL. Never embed `password=` in another value. For `key=value` strings in which `password` or `sslpassword` is followed by another key, single-quote the password and backslash-escape its quotes and backslashes.

**Does a URL contradict itself?** Compare the query, after the `?`, with the rest. If user, password, host, port, or database differ, the query's value stays and the other is deleted.

**Are you coming from 0.17.0 or earlier?** Then two more conditions can break the migration or the server. A migration routed through a pooler in transaction mode needs a direct connection: `migrate.database.url` in the server values file on Kubernetes, or `store.migrate_database_url` on Docker Compose. And `store.control_database_url` or `store.listen_database_url`, if you set them, must target the database that `store.database_url` targets.

**Does your own authorization service match actions by pattern?** If it replaces the built-in roles and you are moving to 0.20.0, review each such rule. Permitting all `list` actions exposes people's memories to one another in that release.